Fallback credit depends on a beta header, and the set of valid values changes with the cloud platform that serves the request. This Messages API beta lowers the cost of retrying a refused Claude request on another model. The Claude API, Claude Platform on AWS, Microsoft Foundry and Claude Models on Google Cloud (Anthropic managed) list four header values. Amazon Bedrock, Amazon Bedrock (bedrock-runtime) and Claude Models on Google Cloud (Google managed) list two. Managed Agents doesn't offer fallback credit at all.